**In-app Workforce Identity sign-in for Claude Code**

In-app Workforce Identity sign-in is **Vertex AI** with **Workforce Identity** on the Enterprise Admin Console's **Connection** page. It requires Claude Code 2.1.345 or later, and on earlier versions each developer needs their own Google Cloud credentials. Developers sign in through the identity provider, with an account that the workforce pool gives access to the project. The terminal must reach the identity provider and `sts.googleapis.com`, and the browser must reach the identity provider. If **Workforce Identity sign-in flow** is `browser` or empty, the admin registers the redirect URI for the terminal. A `broker` flow works only after browser sign-in is allowed.